An internal-tools developer at a travel-booking company keeps a portal that tracks who holds which role in each vendor system. For the company's Claude Console organization, changes to admins have been a manual checklist item: when a team lead moves on, someone gets a reminder to update things by hand.

The Admin API on Claude Platform now reaches this case. As of January 7, 2027, it can manage admins in most Claude Console organizations, so the portal can aim to handle those changes programmatically.

Two conditions matter for planning. The capability covers most organizations, not all, so she should confirm that hers is included before retiring the checklist. Also as of January 7, 2027, API keys by default cannot perform sensitive actions, such as inviting members, in a Claude Console organization.